Autocomplete in Xcode is not showing what a developer expected. She maintains a real-estate listing app, has imported `ClaudeForFoundationModels`, and wants to assemble raw request bodies for Claude's Messages API, with the idea of reusing that code for a nightly server job that rewrites listings.

Claude for Foundation Models, the beta Swift package for the OS 27 releases, is not a general-purpose Messages API client. What it exposes publicly is the conformance that makes Claude a provider in Apple's Foundation Models framework, together with types that configure that provider and report on it. Examples are `ClaudeLanguageModel`, `ClaudeModel`, `AuthMode`, `ClaudeServerTool`, and `ClaudeServerToolActivity`.

Inside the app, she talks to Claude through `LanguageModelSession`. For the nightly job, which wants the Messages API directly, the Client SDKs give that access in another language.